Mei is debugging a server she wrote for an AI helpdesk app. Her server sometimes asks the user a follow-up question, but one calling app has no way to show such questions. She needs to know, per call, what the caller can handle.

Capability negotiation in Model Context Protocol (MCP) version `2026-07-28` gives her that information. Capabilities are the features each side declares it supports. A client includes its capabilities on every request, under this key:

```
_meta.io.modelcontextprotocol/clientCapabilities
```

Elicitation handling, the ability to deal with a server's request for user input, is one thing a client declares there. Mei's server should read that key on each incoming request and ask its follow-up question only when the client has declared elicitation handling. The obligation runs both ways: client and server must each respect declared capabilities throughout the interaction.